If prompt caching and an effort reduction land in the same commit and accuracy drops, nobody can tell which one is responsible, and undoing the harmful change also undoes the useful one. Claude API cost work avoids this by keeping one lever per diff. A developer applies a single change, reruns the eval for the traffic it touches, and looks at cost per task and pass rate as a pair. The numbers are judged against the last configuration that was kept, or against the baseline when nothing has been applied yet.